On her first day, Mei pasted the environment variables from her team's onboarding notes and wanted proof that Claude Code was really going through the company's AWS account.

Her team uses Claude Platform on AWS, the Anthropic-operated Claude API with AWS authentication, IAM access control and AWS Marketplace billing. Claude Code offers two checks. She starts it in the terminal:

```bash
claude
```

When the provider is active, the startup banner shows `Claude Platform on AWS`. For details, she runs `/status` inside the session. The `API provider` line should read `Claude Platform on AWS`, and the output lists her `Workspace ID` and the `AWS region`. A line for the `Claude Platform on AWS base URL` appears if an override has been set, which is done with `ANTHROPIC_AWS_BASE_URL`, so it can be missing on a setup without one.